**I manage a support queue. My understanding is that Anthropic's customer-support plugin just drafts replies and nothing more. Is that all it does?**

Drafting responses is only one of five jobs. The customer-support plugin in Anthropic's anthropics/knowledge-work-plugins repository also triages tickets, packages escalations, researches customer context, and turns resolved issues into knowledge base articles. To reach the tools a support team uses, it lists connectors for Slack, Intercom, HubSpot, Guru, Jira, Notion and Microsoft 365. A connector links Claude to an external tool through an MCP server. The plugin is built for Claude Cowork and also works with Claude Code.